The bare `409`, one that carries no `error_code`, is how the Claude Enterprise Plugins API reports that a plugin is busy. On `POST /v1/organizations/plugins/{plugin_id}/versions`, it means another upload to the same plugin, or a change to its served version, has not finished yet. The recommended response is to retry shortly. It differs from `409 skill_name_taken`, which calls for renaming a skill or removing an organization skill in claude.ai.